# Five Misconceptions About a Managed Agents Stream in Rust

Each belief below leads to a bug in a Rust client for Claude Managed Agents sessions (beta, under `client.beta().sessions().events()`).

**"The stream replays what I missed."** It delivers only events that come after `stream(&session.id)` is opened. Send the first `user_message` once the stream exists, not before.

**"An agent message is a string."** `AgentMessage(message)` carries `message.content`, a list of blocks. The words are in blocks of the `Text` variant, and other block types are passed over:

```rust
for block in message.content {
    if let BetaManagedAgentsAgentMessageContentBlock::Text(block) = block {
        println!("{}", block.text);
    }
}
```

**"Idle means finished."** A `SessionStatusIdle` event ends the loop only when `idle.stop_reason.kind()` is something other than `"requires_action"`. With that reason, the client continues to read. `SessionStatusTerminated` always ends the loop.

**"An error event ends the run."** `SessionError` is a reason to log `event.error`, not to break. A session that gives up follows the error with an idle or terminated event, and that later event is the exit signal.

**"If the loop exited normally, the agent completed the job."** A session can stop early, for example on a refusal. The idle event reports this in `stop_details`, an optional field separate from the stop reason. Reading both gives the full account:

```rust
if let Some(details) = &idle.stop_details {
    eprintln!("Stopped early: {}", details.kind());
}
if idle.stop_reason.kind() != "requires_action" {
    println!("Stopped: {}", idle.stop_reason.kind());
    break;
}
```

Placing the `stop_details` check above the `break` ensures that the detail is printed before the loop exits.